**My MCP Gateway config needs to point at a CA bundle for an HTTPS upstream. How do I get that file into the pod when MCP Tunnels is deployed with Helm?**

Use the chart values `gateway.extraVolumes` and `gateway.extraVolumeMounts`. In a Helm deployment of MCP Tunnels (private beta), these two values mount any additional file that the gateway's config refers to. A CA bundle is the typical case: the gateway setting `upstream.tls.ca_file` names the file, and the extra volume and volume mount make it available to the gateway. The setting itself goes under `gateway.config`, since fields there are passed through to the config file of the MCP Gateway, the Anthropic-provided component that forwards requests to your MCP servers.